Zero bytes remain on the machine that runs a subtitle-free audiobook chaptering service, and one agent is still writing audio files. The on-call engineer needs to find something disposable and halt the writer.

Full-disk recovery for self-hosted Claude Managed Agents on Docker Compose begins by picking the volume of a session that is no longer needed. Session volumes are named `<project>-ws-<session-id>` and appear in this listing:

```bash
docker system df -v
```

The session ID in the name leads to that session's container:

```bash
docker ps --filter label=cma-server.session=<session-id>
```

Running `docker stop` on the container stops it and also removes it. The engineer repeats the lookup and `docker stop` for any session that is filling the disk, which here is the one still writing audio. Deleting the chosen volume comes afterward and is permanent.